The session limit and weekly limits are the two types of usage limit on paid Claude plans: the session limit resets every five hours, and weekly limits reset once a week. A person who hits either one can wait for it to reset or upgrade their plan. After an upgrade, the new plan's limits apply right away. Verified Ultra accounts don't have the five-hour limit.